**What declaring the MCP Skills extension commits a server to**

A client waits until it has seen a Model Context Protocol (MCP) server declare `io.modelcontextprotocol/skills` before it sends any request to list skills or get a skill entry. In return, the declaration obliges the server to support both operations. File content such as `SKILL.md` travels separately, over `resources/read`. The pair of methods that a declaring server MUST implement is `skills/list` for discovery and `skills/get` for fetching one entry.